**Q: How do I get page two from the Claude compliance chats list? Also, can I decode the cursor and build my own to jump ahead?**

`GET /v1/compliance/apps/chats` uses cursor pagination. For the next page, take `last_id` from the most recent response and send it as `after_id`. For the previous page, take `first_id` and send it as `before_id`.

```http
GET /v1/compliance/apps/chats?after_id=LAST_ID
GET /v1/compliance/apps/chats?before_id=FIRST_ID
```

Don't decode or construct cursors. The Claude API treats them as opaque strings that clients should not parse or interpret, because the format may change without notice. Pass them back exactly as received. A page can also hold fewer than `limit` chats, even none, while `has_more` is true.